Ingrid writes the software that produces exhibit labels for a science museum. Each label has a dozen requirements covering length, reading level, tone and banned phrases. Claude meets most of them on most runs, but a different requirement seems to slip each time.

Her situation shows two of the signs that a chaining workflow is particularly useful: the task is complex with many constraints, and Claude isn't consistently following all the requirements in the prompt. A chaining workflow breaks one large task into smaller, sequential subtasks, each sent as its own focused request.

Ingrid can apply the two-step form. The first request sends her full prompt with every constraint, and she accepts an imperfect label. The second request gives Claude that label along with specific revision instructions, for instance shortening it and removing any banned phrases.